**Q: Install command for Claude Code in the terminal? I switch between a Mac and a Windows machine.**

The command depends on the machine. On macOS, Linux or WSL, paste this into a terminal:

```
curl -fsSL https://claude.ai/install.sh | bash
```

In Windows PowerShell, the equivalent is:

```
irm https://claude.ai/install.ps1 | iex
```

If you manage software with Homebrew, you can use it instead:

```
brew install --cask claude-code
```

Whichever route you take, check the installation afterwards by running:

```
claude --version
```

These commands are for using Claude Code in the terminal. Claude Desktop already includes Claude Code in its "Code" tab, so people who work there can skip them.